Learn with Coursera, a plugin in the Claude plugin marketplace, is used by expressing a learning intent in natural language. It activates automatically when it detects a learning goal. Its listing suggests trying prompts such as "Teach me SQL for product management," "I want to get better at negotiation," and "Help me prepare for a cloud certification." The Coursera connector has to be enabled for catalog search and content delivery.